**Can Claude work with my Airmail inbox, or is there nothing for that?**

There is something for it. Airmail is listed as a plugin in the Claude marketplace, and it lets you manage emails, calendars, contacts and more from Claude. It works through Airmail's MCP server, which supplies the tools that Claude calls to act inside Airmail, the email client for macOS. The marketplace page for the plugin carries an "Add to Claude" button for adding it. Its own one-line summary reads: "Manage emails, calendars, contacts, and more from Claude using Airmail's MCP server."